# Design note: trust boundaries for a computer toolset deployment

**Context.** The service uses the Anthropic TypeScript SDK's beta computer toolset (`computer_toolset_20260801`). A driver, our subclass of `BetaAbstractComputerToolset20260801`, carries out the model's screenshots, clicks and typing on a desktop.

**Threat.** The model is steered by what the screen displays. A web page, a document or a message can be written to push it into typing in the wrong window or triggering a consequential action. For any target other than a throwaway machine, three controls must be in place first: an isolated desktop, consequential actions gated by the `confirm` approval callback, and untrusted handling of the screen. This note settles the first and the third.

**Decision 1: what lives inside the sandbox.** Each session receives its own container or VM, which runs the desktop. It holds no credentials and has no host mounts. Outbound network access is limited to the hosts that the task needs.

**Decision 2: what stays outside.** The model loop, the toolset object and the API key all run or reside outside that container or VM.

| Component | Location |
|---|---|
| Desktop | Per-session container or VM |
| Model loop | Outside |
| Toolset | Outside |
| API key | Outside |

**Decision 3: data coming back from the desktop.** Screen contents, window titles and clipboard text are untrusted input. No component may execute them, store them as trusted, or forward them elsewhere without checking them first.